**The Managed Agents sandbox boundary**

The Claude Managed Agents (beta) sandbox excludes three things by design: the agent loop, session history, and vault secrets. The agent loop runs on Anthropic's servers. Its limits are the ones you set, namely the tool set, the permission policies, and the budget. A budget's amount is given in cents, so "500" means $5.